Customer-owned storage, the bucket in your cloud account that Enterprise Frontier Safeguards (EFS, in beta) requires for encrypted prompts, responses, and model reasoning, doesn't become active the moment you choose it. A new workspace, or one that previously had no bucket, usually begins using it within 10 minutes, although it can take longer. The arrival of the first new object is the signal to start a further 10-minute wait.